**After renewing a customer's Claude token I only save the new `access_token`. The refresh token stays the same, doesn't it?**

It doesn't, and that code will break. A refresh in Linked billing (Claude Platform OAuth, beta), sent before the access token expires, rotates both tokens. The response's `refresh_token` replaces the one you sent, and you need to store it before you start using the new `access_token`. If you keep the old one and send it at the next refresh, more than 30 seconds after its first use, the customer's connection ends and you must link them again. Switch callers to the new access token promptly too, because the earlier one stops working within a few minutes.